The editor of a student newspaper works with an assistant on Claude Sonnet 5.5. Mid-session it needs her own style sheet, a story-ideas document that the whole staff can edit, and notes it stored from last term. The developer plans to paste all three into her next message.

Appending is the right move: preserved thinking on the Claude API ties `thinking` blocks to the system prompt, tools and messages before them, so new material belongs at the tail of the conversation. The kind of message depends on trust.

A file the user expects Claude to follow can go in a user message, which suits the style sheet. Text she would not expect Claude to trust goes only in a `tool_result`. That covers the staff document, since other people can edit it, and the stored memory.